**List Memory Versions (Claude API, beta): method and URL**

List Memory Versions is a beta endpoint of the Claude API that returns the version history of one memory store. Each version records one change to a memory in that store: its creation, a modification or its deletion. The endpoint takes a GET request, and its single path parameter, `memory_store_id`, is the store's ID, which begins with `memstore_`.

```
GET https://api.anthropic.com/v1/memory_stores/{memory_store_id}/memory_versions
```